Duplicate actions in a Zoom Meeting SDK React Native app are avoided by making callback, promise and event handlers idempotent, so that a repeated call has no extra effect. The app should also treat reconnects and waiting-room transitions explicitly, and tie each meeting or session state change to the identity and role of the participant. These three practices make up the event/state handling check in the Zoom plugin's Meeting SDK React Native runbook for Claude.